**Which object holds my MCP server credentials in Claude Managed Agents: the agent or the session?**

The session, by way of a vault. This is a change from the Claude Agent SDK, where `mcp_servers` in Python (`mcpServers` in TypeScript) covers both configuration and authentication in a single place. Claude Managed Agents (beta) divides those two jobs between two objects:

- **Agent:** declares the MCP servers.
- **Session:** supplies the credentials for those servers through a vault.

When you migrate, take your existing MCP configuration apart along that line. The server declarations go into the agent definition that you create once with `client.beta.agents.create(...)`, and the authentication details reach each session through its vault.